**Q: Bedrock memory store in Terraform, creator isn't an IAM user. Which fields identify it?**

The Anthropic Terraform provider (public beta) reads a memory store, a named container for agent memories on Amazon Bedrock, through the `anthropic_beta_bedrock_memory_store` data source. Its `created_by` attribute identifies the caller that created the store. Besides `iam_user_actor`, it has three nested attributes.

`created_by.person_actor` has `issuer`, the person's identity provider, and `subject`, the person's subject at that provider. `created_by.role_actor` has `arn`, the IAM role's ARN, and `role_id`, the role's unique ID. `created_by.root_user_actor` has only `arn`, the root user's ARN. All of these fields are read-only Strings.